Priya has just joined a startup as its first platform engineer. In her first week she must understand a sprawling codebase, get a local server running, keep notes on the technical specifications, and ship one small feature. She asks whether a single Claude extension fits all of that.

The Desktop Commander listing on the Claude marketplace names four main uses, and they match her list. The first is building features and applications from scratch with simple commands. The second is managing development environments: setting up servers, configuring systems and handling processes. The third is managing context and documentation, meaning keeping track of project details and technical specifications. The fourth is exploring existing codebases and projects to navigate and understand complex repositories.